To identify an AWS bucket for External Storage, Terraform takes the owning account's 12-digit ID, the bucket's name and its AWS region. The name drops the `s3://` prefix, runs 3 to 63 characters of lower-case letters, digits and hyphens, and begins and ends with a letter or digit. A region where Anthropic can't use buckets makes activation fail.

```terraform
resource "anthropic_beta_external_storage" "example_beta_external_storage" {
  provider_config = {
    aws = {
      account_id  = "111122223333"
      bucket_name = "acme-safety-retention"
      region      = "us-east-1"
    }
  }
}
```

These sample values fill `account_id`, `bucket_name` and `region` under `provider_config.aws` in the Anthropic Terraform provider's `anthropic_beta_external_storage` resource.